CloudTrail, when used with Claude Platform on AWS, is set up within the customer's own AWS account. Turning it on does not widen what AWS or Anthropic can see. Neither company gains access to your content through logging beyond what billing and service operation require. On this platform Anthropic operates the service, while AWS supplies authentication, IAM-based access control, and billing through AWS Marketplace.